**Where Claude Code finds `bash.exe` on Windows**

A Git installation under `C:\Program Files\Git` or `C:\Program Files (x86)\Git` is the first thing Claude Code checks when it auto-detects Git Bash. After those default locations, it turns to the `git` command on your `PATH` and uses the `bin\bash.exe` belonging to that installation, unless that `git` sits in the folder you launched from or in a `node_modules` or virtual-environment path below it. This automatic search is what happens when the `CLAUDE_CODE_GIT_BASH_PATH` variable has not been set.